A developer on a finance systems team copies Claude usage figures into a spreadsheet by hand every month so that costs can be billed back to each department. The Claude Enterprise Analytics API can replace that manual step. It provides the same usage and cost data as the other analytics surfaces, pulled programmatically into the organization's own finance tooling, and it is the surface to use for reconciliation and chargeback. It breaks usage and cost down by group, which suits her department view. She needs a key first, and a Primary Owner is the one who generates it. One scope limit matters when automating: the Analytics API reads usage, while setting per-member spend caps is the job of a different interface, the Spend Limits API.